Suppose every nightly session of a Claude API agent should begin with "Review any open pull requests. Start with the oldest." Write that text as the prose of a Markdown file, and put the request body in the frontmatter, including the timing:

```yaml
schedule:
  type: cron
  expression: "0 3 * * *"
  timezone: America/Los_Angeles
```

Stored in `deployments/`, the file defines a deployment. `ant apply` (CLI 1.30.0 or newer) uses the prose as each session's opening message.